An `end_turn` response, whether finished or empty, yields nothing further when it is sent back to the Claude Messages API with no additions. The `stop_reason` value `end_turn` shows that Claude completed its turn. Having determined that it is done, Claude remains done, so an unmodified retry won't help. Returning a completed response without adding anything is in fact listed among the common causes of empty responses, which have exactly 2–3 tokens and no content.